**What goes in the form when uploading a file to the Claude API**

Two pieces of information fit in the multipart form of a Claude API file upload: the binary content, and, if wanted, a lifetime for it counted in seconds. The content belongs in the form field `file`. The lifetime belongs in `expires_in_seconds`, a number that may be omitted. These two fields make up the body parameters of Upload File, the beta Files method served at `POST /v1/files`.